In a language tutoring app, a home-made router rewrites the opening of the prompt whenever a learner needs another tool, such as a pronunciation scorer. The developer wants to know where a late-arriving tool would land if the platform handled this.

The Claude API's tool search tool, available on Claude 4.5 and later models, does it inside the conversation. Tools marked `defer_loading: true` are left out of the system-prompt prefix. When Claude finds one through search, the API appends a small pointer inline in the conversation:

```json
{ "type": "tool_reference", "tool_name": "score_pronunciation" }
```

The API then expands that `tool_reference` block into the tool's full definition before passing it to Claude. All of this is internal, so the router can be removed. The app keeps sending every definition, deferred ones included, in the `tools` array of each request.